**Must a scheme refusal be wrapped in an array of blocks?**

No, a simple string works. When your application limits browsing to http and https and Claude requests some other kind of URL, the reply can hold the reason directly in `content`. For the browser use tool (`browser_toolset_20260801`) on the Claude API, pair that string with `is_error: true` and the echoed `toolset_name`:

```json
{
  "type": "tool_result",
  "tool_use_id": "toolu_...",
  "toolset_name": "browser",
  "is_error": true,
  "content": "Error: Navigation refused. Only http and https URLs are allowed."
}
```